Claude Managed Agents, and approaches like it, let Datadog's agent sessions run longer, sometimes for days, according to a claude.com article dated July 21, 2026. During those sessions each agent invented its own tools, its own glue code and its own conventions. The agents became significantly more useful, but they needed humans to bridge the gap between what agents executed and tools that had been designed for humans.